**The portal shows different things to different people at the submit stage of EFS. What does each screen mean?**

There are three cases when you apply for Enterprise Frontier Safeguards (EFS, in beta) in Anthropic's Verification Portal:

- **In review** after submitting: the application went through, and you wait for the decision.
- A message after submitting that your organization isn't eligible yet: the portal didn't send the application. Nothing is under review, so no decision is coming.
- A button such as **Set up organizations** or **Accept terms** where the application would be: your company is already eligible. Skip applying and go to Finish setup, the final step.